Picture an application server that sends messages to Claude and receives messages back, while also holding connections to two specialized servers that each wrap an outside service. In Model Context Protocol (MCP) terms, those specialized servers are MCP Servers, and the developer's application server connecting to them is the MCP Client. One client can connect to a single MCP Server or to several of them.